**I saved the operator guide from our first install of self-hosted Claude Managed Agents to our team wiki. We're upgrading next week. It's the same document every time, right?**

Don't assume so, because the guide is tied to a version. Every release of self-hosted Claude Managed Agents (the option where you host the service and the sandboxes yourself) comes as an archive, and each archive includes `operator-guide.md`, an operator guide for that particular version. The copy on your wiki was written for the release that you first installed. You install each release yourself with this option, so when you unpack the new archive, take its `operator-guide.md` and work from that one for the version that you're moving to.